After a Claude Console organization linked under a Claude Enterprise parent accepts the Enterprise Frontier Safeguards and Enterprise Data Controls terms, an admin may want proof that the Compliance API is active. Two signals provide it. In code, a `state.type` value of `enabled` is the confirmation, and it comes back from Get Compliance Settings, an Admin API endpoint called with the organization's Console Admin API key. In the browser, the sign is a **Compliance API** toggle that is locked on, found on the Claude Console's Compliance page at `platform.claude.com/data-controls/compliance`.